Tomás does bookkeeping automation for a small architecture firm on the Team plan. One step of his routine lives in a desktop program with buttons and text fields, and he wonders whether Claude could handle the mouse and keyboard work there.

Computer use in Claude Code addresses this kind of task. Announced by Anthropic on December 4, 2026, as a beta on Team and Enterprise plans, it lets a user direct Claude to click and type in desktop apps. The user gives the direction, and the apps involved are the ones that the user approves. For Tomás, that means approving the desktop program and then telling Claude what to click and type in it. His firm must also have the feature available: the beta was rolling out gradually to eligible Team and Enterprise organizations, and computer use is off by default.